Creating or updating a Claude Console workspace with `inference_data_privacy`, the field that sets its External Storage or human review, is a sensitive Admin API action. An access token with the `org:admin` scope is the standard credential for it. Enabling **Allow API keys to perform sensitive actions** leaves one credential still unable to make this change, the Console Admin API key, because no user or service account owns it.